A **Connect tokens** section is one of three things to check on an MCP tunnel's page in Claude Enterprise, under **Organization settings > Tunnels**. If that section is present and the page has neither a **Beta** badge nor a **Beta token**, the tunnel runs release 3.0.0 or later. Its migration path is the standard upgrade to a new release. All three conditions must hold for this reading of the page to apply.